Version 1.0.0 of the Anthropic PHP SDK is the minimum for Anthropic's PHP examples of Claude Managed Agents. The difference concerns `::with()`, the static method used to construct typed parameter objects. Versions before 1.0.0 require a `type:` argument on most `::with()` calls, whereas the examples leave that argument out. The following line is written for 1.0.0 or later and passes no `type:`:

```php
use Anthropic\Beta\Agents\BetaManagedAgentsWebFetchToolConfigParams;

$config = BetaManagedAgentsWebFetchToolConfigParams::with(enabled: false);
```